**Q: We run our own OAuth server in front of our internal APIs. How would Claude in Slack actually get a token to call them?**

A: Through an authorization server connection, which is part of Claude Tag's federated agent access. The exchange has three steps. First, Claude presents a short-lived identity token to the OAuth 2.0 authorization server that your organization runs. Second, if your server accepts that identity token, it returns one of your own access tokens. Third, Claude calls your APIs with the access token it received. Two different tokens are involved: the identity token says who is asking, and the access token from your server is what your APIs see. Your server makes the decision about whether to issue the access token.